**My script pasted a `pluginver_` ID into the plugin lookup URL. I expected "not found" but got a 400. Shouldn't a wrong ID be a 404?**

Only some wrong IDs are. The Claude Enterprise Plugins API separates two failures on paths such as `GET /v1/organizations/plugins/{plugin_id}`:

- A `plugin_id` without the `plugin_` prefix returns `400`. A version ID falls here, since `pluginver_` is a different prefix.
- A `plugin_id` that has the `plugin_` prefix but isn't in your organization's inventory returns `404`.

So a `400` here tells you to fix what your script passes, usually by using the plugin object's `id` field. A `404` tells you that the ID is shaped like a plugin ID but your organization's inventory has no such plugin.